Thinking and the visible reply draw on a single output allowance when Claude 4.6 and later models or Claude Mythos Preview use adaptive thinking, the Claude API mode where the model sizes its own reasoning. An allowance fitted to the reply alone may run out, ending the response with `stop_reason: "max_tokens"`. Either increasing the allowance or reducing `output_config.effort` addresses that. The allowance is the `max_tokens` parameter, which appears as `maxTokens` in the Java and PHP SDKs and `MaxTokens` in C# and Go.